**Worked example: drafting an MCP Interest Group request**

Suppose two developers, Ana and Ravi, want a place to compare notes on testing Model Context Protocol (MCP) servers. They have recurring frustrations but no agreed fix. That fits an Interest Group (IG) as defined in SEP-1302, an MCP governance proposal created on 2025-08-05 and kept as a historical record without later changes. An IG brings together community members interested in an MCP sub-topic or context to share knowledge and gather problems. Some of those problems may merit SEPs (MCP proposals) or other community artifacts, and some may not.

They first look for neighbors among the example IGs that SEP-1302 named, with their Discord channels at the time: #security for security, #auth for auth, #enterprise-wg for internal enterprise use, #hosting-wg for hosting servers, and #client-implementors for implementing clients. The last two look closest.

Their hypothetical draft fills in the five items of the creation template:

- **Facilitator(s):** Ana and Ravi.
- **Maintainer(s) (optional):** none.
- **Potential overlap with other IGs:** the server hosting IG and the client implementation IG.
- **How this IG differentiates itself:** it covers checking server behavior before release, not running servers or building clients.
- **First topic to discuss:** which server bugs members find hardest to reproduce.

Leaving the Maintainer line empty is acceptable. A Maintainer is an official representative from the MCP steering group, and a group is not required to have one. Facilitator is an informal role for shepherding a group or speaking on its behalf. Facilitators and Maintainers carry the responsibility of organizing an IG into meeting its expectations, so in this draft that work falls to Ana and Ravi.